Showing a Claude chat artifact on another website starts with publishing it, which is available for legacy artifacts on Free, Pro, Max, and Ultra plans. You decide which websites may embed it by listing them, with commas between the entries, in a field named Allowed domains. The code to paste into the site comes from clicking "Get embed code" once the artifact is published.